A genealogy assistant built on the Claude API with `claude-opus-5-5` reasons across dozens of census records per family. Its developer needs to shrink long chats but fears that replacing old messages with a digest will spoil the reasoning attached to recent replies.

The worry has a basis. Models with preserved thinking run a prefix check, which compares each earlier thinking block with the conversation that produced it, and a summary replaces part of that conversation. The check accepts the swap when the API wrote the summary. The developer should therefore use compaction (beta, header `compact-2026-09-04`) and keep the recent turns after the returned block. Their thinking can stay valid if the compaction ran on a preserved-thinking model, the turns follow the summarized messages directly and unchanged, and `system` and `tools` stay the same. Behind a summary written by the app's own code, that thinking fails the check.